Python 3.10 is the minimum version for using the Anthropic SDK's client-side MCP helpers. Those helpers let a Python program that manages its own Model Context Protocol (MCP) connection convert MCP tools, prompt messages and resources for the Claude API. Check the interpreter version first, then install the SDK with the extra that includes them, which is named `mcp`:

```bash
pip install "anthropic[mcp]"
```